Getting from a Skill folder on disk to a working Claude API call takes an upload and then a reference. First the Python SDK sends the directory with `client.skills.create()`, using the `files_from_dir` helper from `anthropic.lib`. The create response holds the new custom Agent Skill's ID, which goes under `container["skills"]` as `skill_id`.

```python
import anthropic
from anthropic.lib import files_from_dir

client = anthropic.Anthropic()
skill = client.skills.create(files=files_from_dir("/path/to/dcf_skill"))

response = client.messages.create(
    model="claude-opus-5-6",
    max_tokens=4096,
    container={
        "skills": [{"type": "custom", "skill_id": skill.id, "version": "latest"}]
    },
    messages=[{"role": "user", "content": "Build a DCF valuation model for a SaaS company"}],
    tools=[{"type": "code_execution_20250825", "name": "code_execution"}],
)
```